The platform team behind a ski resort's lift-pass system sets `HTTPS_PROXY` on every server and assumes that this covers all outbound connections. They plan to let agents clone the gate-scanner code and want to know which path the traffic takes and whether an agent could see their repository credentials.

In self-hosted Claude Managed Agents, your server relays Git traffic between a session's sandbox and the Git host. It connects to the host directly and ignores `HTTPS_PROXY` for that traffic, so the team must let the server reach the Git host through their network rules. The proxy setting won't carry the connection.

The relay also answers the credentials question. The server adds the access token as the traffic passes through, so the token never enters the sandbox where the agent works.